**For convenience I'm reusing my authenticated HTTP client to download MCP icons, and some servers point their icons at a third-party CDN. Any problem with either of those?**

Both conflict with the icon security rules in the Model Context Protocol specification (2026-07-28). Icons have to be fetched without credentials, which means no cookies, no `Authorization` headers and no client credentials, so download them with a request that carries none of these. Consumers of icon metadata must also verify that an icon URI has the same origin as the server. A third-party CDN is a different origin and fails that check, which exists to minimize the risk of exposing data or tracking information to third parties.